Database administrators paste a slow query into a small Rust utility and ask Claude why it drags. The utility's author wants the explanation to appear as it is written and also wants the whole answer afterwards for a report, but he is unsure how the pieces fit together.

Streaming in the Claude API Rust SDK covers both goals in three steps: open the stream, loop over its events, then collect the complete message.

```rust
use std::io::Write;

let mut stream = client.messages().create_stream(params).accumulate().await?;
while let Some(event) = stream.try_next().await? {
    if let Some(text) = event.text_delta() {
        print!("{text}");
        std::io::stdout().flush()?;
    }
}
let message = stream.final_message().await?;
```

`accumulate()`, placed before `.await`, makes the stream build the final message. `text_delta()` gives the new piece of text when an event carries one. The SDK does not retry a started stream, so an API error midway reaches the caller as `anthropic::StreamError::Event`.